**Is it either/or between `managed-mcp.json` and `managedMcpServers`? What does Claude Code do if we ship both and a name appears twice?**

You can deploy both. `managed-mcp.json` sets a fixed server list under exclusive control, so servers that users configure in Claude Code don't load. `managedMcpServers` is a managed setting (v2.1.259 or later) that provides remote servers to every user. With the two in place, Claude Code loads the file's servers and the provided servers together.

On a name clash, the `managed-mcp.json` entry takes precedence. If each defines `search`, users get the definition from the file.

This has a consequence when disabling MCP: provided servers still load under an empty `{"mcpServers": {}}` file, so leave `managedMcpServers` unset in that case.